**`httpx2` in Anthropic Python SDK v1.0**

`httpx2` is a maintained, API-compatible fork of `httpx`, and it is the HTTP layer of the Anthropic Python SDK from v1.0, released August 20, 2026. Build any custom `http_client`, `Timeout`, or transport object from `httpx2`. The SDK's `DefaultHttpxClient` helpers are unchanged. An application that relies on tracing or mocking libraries that patch `httpx` should make this call at startup:

```python
import httpx2

httpx2.alias_httpx()
```